**Q: If an artifact I make in a Claude Enterprise chat is under our BAA, does it stay covered when I publish it as a page?**

No. Anthropic's Business Associate Agreement (BAA) covers artifacts in chat as Eligible Services, under versions of the BAA accepted after 12/2/25, once your Primary Owner has activated HIPAA compliance and accepted the agreement. Published artifact pages fall outside that coverage. Artifacts in Cowork (local mode) and in Claude Code (local mode) aren't covered either; local mode means a session running on a member's own computer. These exclusions hold even when published pages or those other artifacts are accessible in your Claude Enterprise organization.